**Decision guide: which MCP component rejects what under SEP-2243**

SEP-2243 is the Model Context Protocol (MCP) proposal, created 2026-02-04, that exposes request fields as HTTP headers on the Streamable HTTP transport. A tool property annotated with `x-mcp-header` is mirrored into a custom `Mcp-Param-{Name}` header. The SEP is Final and describes the design as accepted, with later changes found in the current specification. It assigns different rejections to different parties.

**Is the header name malformed? The client rejects the tool definition.** This is a MUST. It covers an empty `"x-mcp-header": ""` and any name with a space (`"My Region"`), a colon (`"Region:Primary"`), a non-ASCII character (`"Région"`) or a control character (`"Region\t1"`).

**Do two properties share a header name? The client rejects the tool definition.** Uniqueness is judged without regard to case. Declaring `"Region"` twice is a conflict, and `"Region"` beside `"REGION"` is the same conflict. This is also a MUST.

**Is the annotation on an unsupported property? The server rejects the tool definition.** The server MUST refuse `x-mcp-header` on `"type": "array"`, `"type": "object"` or `"type": "null"`, and on any property that sits inside an object.

**Does a request disagree with itself? The server rejects the request.** A mismatch such as `Mcp-Name: foo` with `"params": {"name": "bar"}`, or a missing `Mcp-Method`, MUST produce HTTP 400 with error code `-32001`.

**Are the headers oversized or too numerous? The deployment rejects the request.** This rule is a SHOULD, and its timing matters: the check runs early in the pipeline, before any Base64 decoding or body parsing, to mitigate denial of service through crafted payloads.